**We use customer-managed keys with Claude Enterprise. I believe that means the Unified Claude rollout leaves our setup unchanged. Correct?**

Yes. Anthropic's changelog says that Claude Enterprise organizations with customer-managed keys stay on their current setup instead of moving to Unified Claude, its one experience for chat and Cowork. Two other groups are treated the same way: organizations with zero data retention for Claude Code, and organizations with HIPAA. The rest of the rollout works differently. New Enterprise organizations have Unified Claude on by default, and Anthropic said that existing ones would get it on by default on November 16 unless an admin opts out for now with "Keep disabled".